To trace problems, the developer of a library-catalog helper writes a fresh tracking number at the top of Claude's standing instructions on each call. Since then `usage.cache_read_input_tokens` has been zero.

Cache diagnostics on the Claude API, given the previous response's `id`, reports `system_changed`: the `system` parameter differs between requests. The typical cause is a request ID, timestamp or other per-request value interpolated into the system prompt. The repair is to make the system prompt a byte-stable constant and move the changing value into the `user` message about to be sent. In the Python SDK:

```python
SYSTEM = "You help patrons search the catalog. <document>...</document>"

messages.append({"role": "user", "content": f"Request {request_id}: {question}"})

response = client.beta.messages.create(
    model="claude-opus-5-6",
    max_tokens=1024,
    cache_control={"type": "ephemeral"},
    system=SYSTEM,
    messages=messages,
    diagnostics={"previous_message_id": prev_id},
)
```

Here `prev_id` holds the previous response's `id`.